**Q: What's the safe way to put prices in a skill that runs in Claude Code and Claude Desktop on third-party (3P)?**

Below the frontmatter of `SKILL.md`, use one of two forms. Without them, both products can mistake the `$5` in `$5,000` for an argument placeholder and swap in a word typed after the skill is selected with `/`.

1. Escape the dollar sign: `\$5,000`. Claude Code and Claude Desktop on third-party (3P) both strip the backslash.
2. Drop the sign: `USD 5,000`. The side effect is that Claude's output can then say USD as well.

One exception applies to the first form: the backslash must stay out of the `description` field in the frontmatter. It's for the instruction text only.